# Firm, Current or Possible: Grading the Promises in Workflow Run Events

Not every behavior of dynamic workflow run events in Claude Managed Agents (beta) comes with equal certainty. A run is multi-piece work that a session's agent starts, and clients follow it through `workflow_run.*` events. Sorting the behaviors by strength shows where defensive code belongs.

**Firm: build on these**

- `workflow_run.status_running` is sent when the run starts to execute and again each time it resumes from a pause at the session budget.
- A run whose result is an error emits `workflow_run.error` before `workflow_run.status_ended`, with an identical error on both. Keep the run tracked until the second one arrives.

**True today: add a fallback**

- The `workflow_run_phase_id` on `workflow_run.phase_started` currently always matches the `id` of an entry in the `phases` list from `workflow_run.created`. Resolve the phase name through that list, and show the id if no entry matches.

**Possible: never wait on these or rule them out**

- A run that is idle from the start might report `workflow_run.status_idle` before any `status_running`.
- After an interrupt, the pause might produce no `status_idle`.
- After an interrupt, the resume might produce no `status_running`.

**Unspecified: don't infer**

- The delay between `created` and the first `status_running` can be a while, so a gap there is not evidence of failure.
- `status_idle` identifies the run by `workflow_run_id` and says that it entered the `idle` (paused) state, but it gives no reason. The session budget is one possible cause and not the only one.